**Annotated helpers: normalizing Inference hooks values in Python**

The Inference hooks protocol (Claude Enterprise only) grows over time, so an AI security server must cope with values newer than its code. These helpers apply the required fallbacks. Each `known` argument is the set of values that the server was written to handle.

```python
def client_or_null(client, known):
    return client if client in known else None

def reason_or_null(reason, known):
    return reason if reason in known else None

def labels_kind(sensitivity_labels, known):
    kind = sensitivity_labels["type"]
    return kind if kind in known else "not_checked"

def content_kind(content, known):
    kind = content["type"]
    return kind if kind in known else "not_sent"

def user_actor(actor):
    return actor if actor["type"] == "user" else None
```

The first two functions turn a new `source.client` value or an unfamiliar `reason` into `null`, which is `None` in Python. The next pair handles objects with an unrecognized `type`: `sensitivity_labels` is read as `not_checked`, and `content` is read as `not_sent`.

`user_actor` looks at `type` before anything else. `actor` is a union discriminated on that field, `"user"` is the sole kind sent today, and a future kind promises no field except `type`. An individual label of unrecognized `type` carries the same minimal guarantee.

Other novelties need no mapping and are simply skipped: unknown fields at any depth of a frame, unknown `metadata` keys, new `source.application` values, content blocks of unrecognized `type`, and messages whose `role` is neither `user` nor `assistant`, which a later revision may introduce. An unrecognized block type or field is never grounds for rejecting the request.

A tool's arguments in `input` fall outside this rule. They aren't protocol fields, so the scanner inspects them even when their names are unfamiliar.